**Q: Am I reading the mcp-builder Python example correctly that tools don't make HTTP calls themselves and use one common function?**

You are. The complete server in Anthropic's mcp-builder Python guide (anthropics/skills repository) routes API calls through a shared helper, `_make_api_request`, described as a "Reusable function for all API calls."

```python
async def _make_api_request(endpoint: str, method: str = "GET", **kwargs) -> dict:
    async with httpx.AsyncClient() as client:
        response = await client.request(
            method,
            f"{API_BASE_URL}/{endpoint}",
            timeout=30.0,
            **kwargs
        )
        response.raise_for_status()
        return response.json()
```

It opens an `httpx.AsyncClient`, joins the `API_BASE_URL` constant with the endpoint, and sends the request with `timeout=30.0`. The method defaults to `"GET"`, and extra keyword arguments pass through to `client.request`. After `response.raise_for_status()`, it returns `response.json()`. The example's search tool calls it with the endpoint `"users/search"` and a `params` dictionary.